# The tool-use loop in the Kotlin MCP tutorial client

A Model Context Protocol (MCP) client sits between a user, a language model and an MCP server that exposes tools. The Kotlin tutorial client begins by connecting to the server named on the command line and listing its available tools. It then starts a chat session in which the user submits queries, observes tool executions and receives Claude's replies.

Every query follows the same path. The client obtains the tool list from the MCP server and passes the query to Claude together with the tool descriptions. Claude, meaning the model set in the client's `MODEL` constant, chooses which tools to use, if any, and each request comes back as a `tool_use` block. The client, through the MCP server, runs all of the requested calls. It then replays the assistant turn and delivers the results in a single message, attaching the tool descriptions once more.

One such round is a tool-use turn, and a query may need several of them. The cycle ends under either of two conditions: a response arrives with no `tool_use` blocks, or the count reaches the cap `MAX_TOOL_TURNS`. When the cap is hit and the last response still asks for tools, this line of `processQuery` reports it:

```kotlin
if (wantsTools) finalText.add("[Stopped after $MAX_TOOL_TURNS tool-use turns]")
```

The user then sees `[Stopped after 10 tool-use turns]`, which means that Claude was still requesting tools when the turns ran out. Raising the cap or narrowing the query fixes it. The cap itself should stay in the code, because it makes a run that keeps asking for tools halt with a visible message.